**The "get the current date time" tool**

"Get the current date time" is a custom tool, built by the developer for Claude to call, in the reminder project of Claude Academy's "Building with the Claude API" course. It gives Claude the current date and time precisely. The course includes it because of what it calls limited time awareness: Claude might know the current date but not the exact time. A Claude API application that depends on precise time should supply a tool of this kind.